Built on top of the MCP Go SDK, Anthropic's client-side helpers for Go spare you from writing conversion code between Model Context Protocol (MCP) types and Claude API types. They serve cases such as local servers, MCP prompts and MCP resources, where you hold the connection yourself. Their home is a subpackage of the Anthropic Go SDK called `mcp`, fetched like this:

```bash
go get github.com/anthropics/anthropic-sdk-go/v2/mcp
```